Receiving a bare string for each new fragment, with no event object to unpack, is the simpler way to read a Claude API reply as it streams in TypeScript. A developer could loop over the stream and pick out `content_block_delta` events by hand, though that takes more code. The Anthropic TypeScript SDK offers the shortcut as the stream's `text` event, subscribed to with `stream.on("text", ...)`.

```typescript
const stream = client.messages.stream({
  model: "claude-opus-5-6",
  max_tokens: 64000,
  messages: [{ role: "user", content: "Write a limerick about rain" }],
});

stream.on("text", (fragment) => process.stdout.write(fragment));
```